**My understanding is that the Zoom Video SDK's Canvas API needs only a few lines on Windows, while the raw frame route takes dozens. Is that accurate?**

Yes, it matches the comparison table in the partner-built Zoom plugin's Windows Video SDK guide (Anthropic's knowledge-work-plugins repository). The Canvas API, where the SDK renders to your window, is listed at 3 lines of code. The Raw Data Pipe, where you receive frames and render them yourself, is listed at 50+ lines.

The table also calls the Canvas API hardware-accelerated with professional quality and recommends it for standard apps. It describes the Raw Data Pipe as CPU-bound, with quality that depends on the implementation, and recommends it for advanced processing.